The browser and computer toolsets in Anthropic's Python and TypeScript SDKs are in beta on these platforms:

- Claude API
- Amazon Bedrock
- Claude Platform on AWS
- Claude Models on Google Cloud (Anthropic managed)
- Claude Models on Google Cloud (Google managed)
- Microsoft Foundry

The default `Anthropic` client calls the Claude API. For any of the other platforms, create that platform's SDK client in its place.